The `policy-drafting` skill, part of the employment-legal plugin in Anthropic's anthropics/claude-for-legal repository, ends its workflow with a cross-check of the drafted policy. It asks whether the policy conflicts with anything already in the handbook, whether it promises more than the company intends to deliver, and whether it inadvertently creates a contract. The skill notes that courts hold employers to handbook promises. Since some states treat handbook policies as contractual, it calls for the standard "this is not a contract" language if the handbook doesn't already include it.